Archiving a session in Claude Managed Agents is permanent: there is no way to undo it, and the archived session can lose its files. Archiving is one of two options for an existing session after an administrator fixes an agent flagged by risk detection. The other option is to update that session's tools.